# Design Note: Laying Out a Prompt Builder for Claude API Prompt Caching

**Context.** A product help assistant sends the Claude API a fixed tool list, a long product manual as its system prompt, a summary of the user's current workspace, and the user's latest question. Prompt caching lets later requests reuse the leading part of a prompt, up to a `cache_control` marker called a breakpoint.

**Principle.** The cache matches on prefixes, so the builder is designed around ordering first and markers second. A correct order makes most caching work for free. A wrong order cannot be rescued by any number of `cache_control` markers.

**Layout.** Each input gets its position from how often it changes:

| Input | Changes | Position |
|---|---|---|
| Tool list, product manual | Never | Early, before any breakpoint |
| Workspace summary | Per session | After the global prefix, cached per session |
| Latest question | Per turn | At the end, after the last breakpoint |
| Request UUID, current time | Per request | Removed, or moved to the very end |

The last row covers timestamps, UUIDs and random IDs alike. The builder drops such a value if the prompt can do without it and otherwise emits it last, where it has no cached content behind it to invalidate.

**Marker for the shared portion.** The manual is the same across many requests, so the breakpoint goes on the last system text block:

```json
"system": [
  {"type": "text", "text": "<product manual>", "cache_control": {"type": "ephemeral"}}
]
```

The tools need no marker of their own. A request renders as `tools`, then `system`, then `messages`, which puts the tool list ahead of this breakpoint and caches it together with the system prompt.